**What is the Brex thing in the Claude marketplace for?**

Brex has a listing in the Claude marketplace under the tagline "Intelligent finance automation". Its stated purpose is to connect Brex to Claude so that a company can automate its finances. The listing has an "Add to Claude" link and describes two groups of users: finance staff, who monitor compliance and run queries, and employees, who get memo guidance, policy answers and status updates. It names ten tools, including list_my_expenses, get_expense_policy and list_users.